**Which notes Claude uses in a given conversation**

If Claude neither recalls nor saves notes in a chat that belongs to no project, the app may be older than Claude Desktop 20.3155.0 or part of Claude for Government, where only conversations inside a project use memory. Otherwise, from 20.3155.0 on, Claude Desktop on third-party (3P) picks by location: the project's notes within a project, the user's notes elsewhere. Claude can both read and update them through memory in Chat.